**Commands to check a Claude Enterprise MCP tunnel's connection, Helm and Compose?**

On Helm, list the pods and search the tunnel client's log:

```bash
kubectl -n mcp-tunnel get pods -l app.kubernetes.io/component=gateway
kubectl -n mcp-tunnel logs -l app.kubernetes.io/component=gateway -c tunnel-client --prefix --tail=-1 |
  grep -E "relay authenticated|at capacity"
```

Every pod should show `2/2` under `READY`. Swap in your own install name if it isn't `mcp-tunnel`. On Docker Compose, run this from the deployment directory:

```bash
docker compose logs tunnel-client | grep -E "relay authenticated|at capacity"
```

Either way, expect `relay authenticated` lines listing your route names, with no `at capacity` line. Research preview tunnels in claude.ai need release 3.0.0 or later for this check.